Marisol builds lab software for a university chemistry group. She is designing a small form through which students push instrument printouts to Anthropic, and she wonders how many inputs the request behind that form can carry.

The answer is two. Upload File, the beta Files method of the Claude API at `POST /v1/files`, defines two form-data body parameters. The first is `file`, which holds the binary file being uploaded. The second is `expires_in_seconds`, an optional number between 3600 and 7776000 that sets how long after upload the file expires.

```bash
curl https://api.anthropic.com/v1/files \
    -H 'Content-Type: multipart/form-data' \
    -H 'anthropic-version: 2026-10-21' \
    -H "Authorization: Bearer $ANTHROPIC_API_KEY" \
    -F 'file=@/path/to/file' \
    -F 'expires_in_seconds=86400'
```

Her form ends up with a file picker and one optional lifetime box. If a student leaves the box blank, the request sends `file` alone.